**Q: Can I just type the name of our top-level Purview label into the block list and have everything under it covered?**

Neither part works that way. In Claude Desktop on 3P (third-party), each item in the `sensitivityLabels` array of the `microsoft365` entry in `managedMcpServers` needs two fields. `labelId` is the Purview label's GUID, not its name. `effect` has one possible value, "block", which means that the connector refuses to read or change files and email carrying the label. A parent label does not cover its sublabels, so add an item for each sublabel as well.

```json
"sensitivityLabels": [
  { "labelId": "<parent-label-guid>", "effect": "block" },
  { "labelId": "<sublabel-guid>", "effect": "block" }
]
```